**Review comments on a draft plan for adding a customer to an EFS platform**

A teammate at a company that offers Enterprise Frontier Safeguards (EFS) to its customers submitted this draft:

> 1. Set up the customer's bucket.
> 2. Subscribe to `user_profile.program_status_updated`.
> 3. Treat that event as our only view of the customer's status.

**Comment on step 1.** This line hides what the platform can do during customer bucket setup. We are able to look up buckets, and we are able to reuse a linked workspace, so the plan should mention both. Bucket setup also has setup files that we can review, and I suggest adding that review as its own line.

**Comment on step 2.** The event name is right. List it in `enabled_events` with the API (`enabledEvents` in Java and PHP, `EnabledEvents` in C# and Go), or choose **Program status updated** in the Claude Console. Note in the plan that organization webhooks are available only on Claude Platform. An organization approved to offer EFS usually does not need to request access to them.

**Comment on step 3.** Please change this. The status change event is one of three things that make up an EFS platform's status fields and events, and the other two are status values and features. The event leaves some changes unreported, so we still retrieve each customer's user profile on a schedule and read `programs.efs`. When an event arrives, the handler should retrieve the profile named in `data.user_profile_id`, because the status there can be newer than the event. The plan also needs a line for features. If one we rely on is `inactive` and we did not remove the customer's eligibility mark, we ask our Anthropic account team. For a customer on zero data retention (ZDR) instead of EFS, the rules for stopping ZDR apply in that case.